The forward proxy instructions for Claude Enterprise MCP tunnels include a step named **Continue the deployment**, with one case for a failed setup and another for a running stack. The log that held the error decides which one you take. For an error from the tunnel client, begin where you choose what the forward proxy inspects, and finish with the running-stack case. The tunnel client message that sends you there is `certificate signed by unknown authority`. Research preview tunnels on releases before 3.0.0 aren't covered.